**Worked example: finishing the second half of a Claude Academy course**

Priya is a developer partway through "Tool use with the Messages API" on Claude Academy. She has three tasks in mind for Claude and wants to know what remains before she reaches the end of the course.

Her first task needs Claude to write some code and then run it. Under the heading "Tools Anthropic provides" she finds "Code execution: Claude runs the code it writes". Her second task calls for answers taken from websites that her team trusts, which matches "Web search: Answers from the sites you trust". The third involves an old desktop program that has no API, and the lesson "Computer use: Automate desktop software with no API" addresses that situation. Code execution, web search and computer use are the three Anthropic-provided tools that the course covers.

Because her plans lean heavily on tools, Priya also cares about what the requests will cost. The next part of the course, "Costs of tool-heavy requests", deals with this in a lesson named "Cut the cost of tool-heavy workflows".

From that lesson she moves straight to the course quiz. The course has a single quiz, and Claude Academy lists it at 10 minutes, so she sets that much time aside. The quiz is not the final item. The lesson "Start fixing your own tools" follows it, and a completion badge is listed after that lesson.